The `/hookify` command file in Anthropic's hookify plugin for Claude Code lists four steps for when rule file creation fails. First, check the current working directory with `pwd`. Second, ensure the `.claude/` directory exists, creating it with `mkdir` if needed. Third, use an absolute path if needed:

```
{cwd}/.claude/hookify.{name}.local.md
```

Fourth, verify that the file was created, using Glob or `ls`.